After a restaurant group adopted the unified Claude experience, its chefs began setting up weekly menu-costing jobs there. The developer who collects past costing conversations into a shared library wondered whether jobs made this way needed a second integration.

They don't. These are Cowork scheduled tasks, and the Compliance API's remote session list returns cloud runs of Cowork scheduled tasks, including tasks that users create in the unified Claude experience. The remote session endpoints are read-only, serve Claude Enterprise organizations only, and take a Compliance Access Key with the `read:compliance_user_data` scope.

There is a catch for the library. If a chef deletes a costing task, the sessions that its runs started are deleted with it and can't be recovered through the Compliance API. Since a chef may do that at any time, the developer should export the wanted transcripts on a regular schedule.